Sideways scrolling is ruled out on pages made by Anthropic's Small Business plugin, so any wide table is placed inside a wrapper of its own with `overflow-x: auto`. Vertical spacing follows a rule too: the 1.25rem between content panels comes from `gap`, not from margins on the panels. The column holding them is capped at `max-width: 840px`, centered with `margin: 0 auto`, and padded with `padding: 2rem 1.5rem`. These values belong to the flex-column `.page` class of the ledger-card layout, described in `small-business/shared/artifact-style.md`.